`command-channel-status` is an event in the Zoom Video SDK for Web. It fires when the status of the command channel changes, and the payload handed to the listener is a `ConnectionState` value. The events reference in the Zoom plugin, a partner-built Claude plugin in Anthropic's knowledge-work-plugins repository, shows the registration with this signature:

```typescript
client.on('command-channel-status', (payload: ConnectionState) => {});
```